Columns named `item_1`, `item_2` and `item_3` were enough for an auto-repair shop's billing tool until a parts bill arrived with nine entries. The developer needs the header details once and a list of entries of any length beneath them.

Structured outputs, the Claude Platform feature that makes Claude's response follow a JSON schema sent with the request, accept this shape. In the Anthropic Python SDK the schema can be built from nested Pydantic `BaseModel` classes: one class describes a single entry, and the outer class holds a list of them.

```python
from pydantic import BaseModel


class LineItem(BaseModel):
    description: str
    quantity: float
    unit_price: float


class Invoice(BaseModel):
    invoice_number: str
    date: str
    total_amount: float
    line_items: list[LineItem]
    customer_name: str
```

The outer class is what goes into the request, as `output_format=Invoice` in `client.messages.parse()`, with a supported model such as `claude-opus-5-6`. The result is read from `response.parsed_output`.